An engineer moving a Claude integration from one platform to another, or switching it to a different mode, has a specific question about refused requests: how is the credit token on a refusal handled in the new setup? Claude Platform answers this mode by mode and platform by platform. The handling appears under fallback credit redemption, the topic that also explains when a refusal has a credit token and what a retry must match.